**Building a tailored due diligence checklist for a private equity deal**

A deal team that needs a due diligence checklist fitted to one target company, rather than a generic list, wants it shaped by three things: the company's sector, the type of deal and how complex it is. It also wants request lists, a way to track status and a way to escalate red flags across every major workstream. Anthropic's financial-services repository on GitHub (anthropics/financial-services) provides a skill for generating and tracking such checklists. It sits in the private-equity vertical plugin and is named dd-checklist.